Two squads at a comic-book studio stream dialogue drafts from Claude, one from PHP and one from Java. Given the same kind of refusal, PHP's backup model answered and Java's stayed silent.

Both use the beta client-side fallback middleware, which retries `stop_reason: "refusal"` on listed models. When streaming, the outcome depends on whether the refusal carries a credit token and on when it arrives:

| Streamed refusal | Python, Go, PHP | TypeScript, C#, Java, Ruby |
| --- | --- | --- |
| With a token | Retried | Retried |
| No token, before any output | Retried | Returned |
| No token, partway through | Returned | Returned |

The squads hit the middle row. One thing to check in Java is the `betas` option, which defaults to `fallback-credit-2026-07-01`. An empty list sends no beta, and refusals then have no credit token. PHP and Go always send that beta.